A consultant has two clients interested in the same packaged snacks industry. One is hunting for a company to buy, and the other is a foreign manufacturer deciding whether to start selling there. She wonders if a single report can serve both. The `sector-overview` skill in Anthropic's anthropics/financial-services repository tells Claude that when an overview is for a client, the "so what" should be tailored to that client's specific situation. It gives three examples: M&A target identification, competitive positioning and market entry. Her first client fits M&A target identification and her second fits market entry, so the takeaways differ between them. In practice she sets the purpose as a client report during the skill's scoping step and describes each client's situation, so that the conclusions address the decision that client faces.